A developer's travel itinerary planner exits immediately on follow-up requests, before any hotel lookup is answered. She had switched her Python client for Claude Managed Agents (beta) to Anthropic's reference custom tool loop but kept her old order: start listening, then send the traveler's request.

The two loops expect opposite orders. With the simple streaming loop, the stream is opened before the `user.message` event is sent. With the reference loop, the `user.message` goes first and the loop starts afterwards.

On startup, the reference loop reads the session history and ends at once if the last turn there is over. Launched before the follow-up is sent, it finds the previous, finished turn and stops. Her fix is to send the traveler's `user.message` through the session's `events.send` method and only then start the loop.